Credential errors in a Java program on macOS, right after signing in with the Anthropic CLI, can come from a folder mismatch. With `XDG_CONFIG_HOME` set on macOS or Linux, `ant auth login` uses `$XDG_CONFIG_HOME/anthropic`, but the Java, Python, PHP and Ruby SDKs for the Claude API keep reading `~/.config/anthropic/`. A 401 is the other symptom, and PHP SDK versions before 1.11.0 have a similar mismatch on Windows. Copy the `Config dir` value from `ant auth status` into `ANTHROPIC_CONFIG_DIR`:

```sh
ant auth status
export ANTHROPIC_CONFIG_DIR="<Config dir value>"
```